**Silent recovery from a gateway `400` or `422` in Claude Code**

An LLM gateway may reject a Claude Code request with `400` or `422` while the session carries on with no visible message and MCP tools now loaded upfront. Another rejection can follow later, because Claude Code goes back to trying on-demand tool loading after a while. When the recovery succeeds, there is nothing for you to fix. What happened is that Claude Code, on v2.1.305 or later, retried the request without MCP tool search.